Under a second is how long creating or restarting a sandbox took in testing, as reported by the README of Anthropic's OpenShell self-hosted sandbox demo. Restarts happen routinely: the sandbox is stopped each time the worker exits, ending all its processes, and the next message to the session brings it back with a fresh token and with `/workspace` and `/tmp` intact. This works because sandboxes are owned by sessions, not by work items, in `managed-agents/self-hosted-sandboxes/openshell` of anthropics/claude-quickstarts.